BUY, OUTPERFORM, HOLD, UNDERPERFORM or SELL is the choice of rating displayed on the first page of the report, next to five market figures. Those figures are the stock's current price, its target price, its 52-week range, the company's market cap and its enterprise value. Task 5 (Report Assembly) of the initiating-coverage skill, in the equity-research plugin of anthropics/financial-services, groups all six into the page 1 rating box.